**Finding pauses and lifecycle changes on a Claude Code Security scan project**

A user who pauses scheduled scanning on a Claude Code Security scan project, unpauses it, lifts a billing pause or edits the project's settings leaves a record in the compliance activity feed of Anthropic's Compliance API. Creating the project, archiving it, unarchiving it and migrating it to a new product experience are logged under the same type. All of these events share one `activity_types[]` value on `GET /v1/compliance/activities`: `claude_code_security_scan_project_updated`.